The `type` field of `thinking` decides whether the Claude Messages API takes `block_binding`, the beta object (header `thinking-binding-controls-2026-08-01`) that sets enforcement of the preserved-thinking check on replayed reasoning. On a model that runs the check, the type to send is `adaptive`. Three other types fail. With `"disabled"`, adding `block_binding` produces a 400 on every model. On Claude Fable 5.2, `enabled` is a 400. On Claude Sonnet 5.5, `"between_tools"` rejects `block_binding`.